The Intuition Pumps for Scientific Problem Ideation skill, a reference file in Anthropic's bio-research plugin, is based on a problem choice framework developed by Michael A. Fischbach and Christopher T. Walsh. The skill cites the framework as described in "Problem choice and decision trees in science and engineering," published in Cell in 2024.